About 3 hours was enough for a complete V1 of a project that, by its builder's account, normally takes weeks at HubSpot. The blog team needed walkthroughs, prompt frameworks, Loom tutorials and a polished interface in one internal place. Principal AI Technical Specialist Tim B. delivered this in one Claude Cowork session, building and iterating on skills as he went, and produced the result as a Claude artifact on the company's enterprise plan, where it was gated to HubSpot by default. The finished product is HubSpot's internal AI enablement hub for the blog team.